**If I just delete the `thinking` field from my requests, Claude Haiku 5.5 won't think at all, right?**

No. When a Messages API request to Claude Haiku 5.5 omits `thinking`, it runs with adaptive thinking. Leaving the field out doesn't switch thinking off, so account for that in `max_tokens` limits and cost estimates.

For requests that set a token budget on an earlier Haiku model, such as `"thinking": {"type": "enabled", "budget_tokens": 8000}` on Claude Haiku 4.5, the value has to change: Claude Haiku 5.5 returns a 400 error for that form. Send the adaptive type instead:

```json
{
  "model": "claude-haiku-5-5",
  "max_tokens": 16000,
  "thinking": { "type": "adaptive" },
  "messages": [{ "role": "user", "content": "Plan a three-step database rollback." }]
}
```